A museum's technical volunteer wants a recorded tour narration to play into a live Windows video session, and wonders where the recording's file name goes. In the registration code of the "Send Raw Audio" example, from the Zoom plugin in anthropics/knowledge-work-plugins, the file is given to the `VirtualMic` object, the example's virtual microphone for the Zoom Video SDK, with `SetAudioFile`. The call is optional and comes before `setExternalAudioSource()`:

```cpp
VirtualMic* virtualMic = new VirtualMic();
virtualMic->SetAudioFile("audio.pcm");
ZoomVideoSDKErrors err = audioHelper->setExternalAudioSource(virtualMic);
```

The example ships this line commented out and marked "Optional: set audio file". It can be skipped because the class has a fallback: without an open file, its send loop generates a 440 Hz sine wave. With a file set, `onMicStartSend` opens it and the loop replays it from the start when it ends.